**Q: A git filter that works in my own shell fails when Claude Code creates a worktree. Same repository, same machine. What should I check?**

Check how the filter's program is named in your git setup. Claude Code 2.1.326 (November 16, 2026) changed three operations to run git with a stricter `PATH`: worktree creation, `/teleport`, and IDE checkouts. The release note warned that a git filter or helper may need its full path as a result. A filter referred to by its bare name can be found in your shell and still be missed during those operations. Try giving the filter its full path, and do the same for any git helper that fails during `/teleport` or an IDE checkout.